One-shotting a code change means handing a model the code and expecting the finished edit in a single pass. That method was half the explanation Niklas Gustavsson gave for a failure, and he called it "very naive." The other half was that the early, pre-Claude large language models were not yet capable enough for the job. Gustavsson is Chief Architect and VP of Engineering at Spotify, and the failure he was describing to Boris Cherny was Spotify's earliest effort to automate its code migrations with LLMs.